**`tool_definition` inside a system message (beta)**

`tool_definition` carries a complete tool into a Claude API conversation that has already begun. It suits a tool learned of late and a tool whose schema changed, and it requires the `inline-tools-2026-09-15` beta header:

```json
{
  "role": "system",
  "content": [
    {
      "type": "tool_addition",
      "tool": {
        "type": "tool_definition",
        "definition": {
          "name": "lookup_order",
          "description": "Find an order by its number.",
          "input_schema": {
            "type": "object",
            "properties": { "order": { "type": "string" } },
            "required": ["order"]
          }
        }
      }
    }
  ]
}
```

Platforms without that header use another route for a new tool: append it to `tools` with `defer_loading: true`, which isn't a change, then offer it by name with `mid-conversation-tool-changes-2026-07-01`.